The `inspection-to-capa` chain in Claude for Manufacturing writes no row of its own to the Quality Register, the Quality command-center page of open corrective actions. Instead `ncr-writeup` writes the row at step 2 and `root-cause-capa` adds the 8D fields at step 6. Both use the key `<site>_<ncr_ref>`, so one chain run leaves one row. The chain reports on the register once, at the end. It calls the register updated only when a publish returned a URL in that run, otherwise saying "The Quality Register was not updated: [reason].", and it never reports the page as shared.